**Q: Do users always have to ask Claude before my MCP App shows up? I'd like them to just open it.**

No, entry points cover this. An MCP App is interactive UI that your MCP server renders in Claude, and entry points let people launch it from the **Artifacts** page without prompting Claude for it. They can also pin the app to the sidebar.

Three conditions apply:

- Entry points aren't offered to every organization, so check yours before building.
- The connector must be backed by a remote server.
- If yours is a directory connector, entry points work only under a Verified listing. People who install from a Community listing don't get them.